A `com.anthropic.claudecode` profile on macOS gained new effect in Claude Desktop v19.9903.0 (2026-12-10): Claude Code began applying the settings placed under `Settings` in that profile. One key called for care. A `cleanupPeriodDays` located there permanently deletes older Code conversations, so administrators were to remove it before computers updated.